The analysis tool changed what Claude could do with code in Claude.ai. Anthropic noted at the October 24, 2024 launch that Claude could always write code, and that the new tool let it run the code, which was JavaScript, within Claude.ai. Anthropic claimed the resulting answers were "not just well-reasoned, but are mathematically precise and reproducible." The announcement tied the tool to Claude 3.5 Sonnet's coding and data skills.